**A status board for an orchestra works with one key only**

An orchestra's operations agent builds a status board by looking up its sessions, deployments and vault credentials. It changes nothing. The script runs in a `limited` cloud sandbox on Claude Managed Agents (beta, header `managed-agents-2026-04-01`) and uses the orchestra's key for some lookups and the concert hall's key for others.

Who owns the key determines the outcome. With a key from the session's organization, reading agents, sessions, environments, deployments, vaults or vault credentials is unaffected by the sandbox errors. The same reads return 403 with another organization's key, as do archiving vaults or vault credentials and reading memory stores, memories or memory versions. Those errors arrive in stages from December 14, 2026.

The lookups on the orchestra's own key can stay. The ones on the hall's key need to move out of the sandbox.